**To get away from edit-related errors on Claude Fable 5.1, could we just move to Claude Opus 5.5 or Claude Sonnet 5.5?**

That won't avoid them. The preserved-thinking prefix check, which verifies that the conversation ahead of a replayed thinking block hasn't changed, runs on both models. It was observed on Claude Opus 5.5 on 2026-09-23 and on Claude Sonnet 5.5 on 2026-09-29. An edited history produced these results, depending on `prefix_mismatch_behavior`:

| Setting | Result |
|---|---|
| `"error"` | 400 |
| `"drop_block"` | `prefix_binding_mismatch` drop |
| unset | `thinking_mismatch_allowed` entry |

One exception applies to Claude Sonnet 5.5: with the thinking type `"between_tools"`, `drop_block` isn't available.